Every Monday morning, Priya, who runs a three-person event planning business, copies her week's appointments out of her calendar and pastes them into a chat so that Claude can help her plan. By Wednesday the pasted list is out of date and she does it all again.

A Claude connector removes the copying. A connector links Claude to an outside app or service, such as a calendar, a set of documents or an issue tracker, so Claude can find information there and take actions for the user. Priya can add a calendar connector to her own Claude account, in claude.ai or the Claude desktop app, by picking it from the Connectors directory at https://claude.ai/customize/connectors. With the connector turned on in a conversation, she asks about her schedule and Claude looks it up in the calendar itself.